An agency builds websites for restaurants and has Claude write menu descriptions in bulk. A new developer lists the background jobs and sees ones that colleagues submitted, results included. She also notices that last month's spending landed just above the configured ceiling.

Both observations match how the Message Batches API works. This API processes Messages requests asynchronously in groups called Message Batches, and each batch is scoped to a Workspace in the Claude Console. All batches created within the Workspace that a request runs in can be viewed, along with their results, which explains the colleagues' jobs.

The ceiling is the spend limit configured for the Workspace in the Claude Console. Because of high throughput and concurrent processing, batches might go slightly over it. If the agency has a firm budget figure, it can set the limit somewhat below that figure to leave room.